**Q: If our `.mcp.json` lists a lot of servers, does Claude Code load every tool definition the moment I start a session?**

By default, no. The servers and their tool schemas load at different times. In interactive Claude Code sessions, the Model Context Protocol (MCP) servers in the project's `.mcp.json` load when the session begins, provided you have approved them. The tool schemas, which describe the tools those servers offer, are deferred by default and load on demand via tool search. So an approved server is loaded from the start of the interactive session, while its individual tool schemas come in later, as they are needed.